Anthropic's IP Allowlist API lets an organization do two things with its IP allowlist through the Admin API: read the list and replace it. An IP allowlist is a list of IP addresses that are allowed. As announced on Dec 9, 2026, the IP Allowlist API is in beta for eligible Claude Enterprise and Claude Console organizations, and Anthropic states that it may change during the beta.